The Memory Stores API is the route for targeted edits to individual memories once a Claude Managed Agents dream has produced its output store. A dream is a research preview job on the Claude API that synthesizes a reorganized memory store from an existing store and session transcripts. Apply the correction directly to that output memory store, and keep such edits out of the dream's `instructions` field, where directives aimed at specific lines generally change nothing.